# Code review: a Claude Code job for Amazon Bedrock in GitLab CI/CD

A developer submitted this draft for Claude Code GitLab CI/CD (beta):

```yaml
claude-bedrock:
  stage: ai
  image: node:24-alpine3.21
  rules:
    - if: '$CI_PIPELINE_SOURCE == "web"'
  id_tokens:
    GITLAB_OIDC_TOKEN:
      aud: https://gitlab.example.com
  before_script:
    - apk add --no-cache bash curl jq git aws-cli
    - curl -fsSL https://claude.ai/install.sh | bash
  script:
    - /bin/gitlab-mcp-server || true
    - >
      claude
      -p "Task: ${AI_FLOW_INPUT:-'Implement the requested changes and open an MR'}"
      --permission-mode acceptEdits
      --allowedTools "Bash Read Edit Write mcp__gitlab"
      --debug
```

**Approved.** The image, the `web` rule, the package list and the `script` block all match the standard Amazon Bedrock example.

**Missing PATH entry.** The installer puts `claude` in `~/.local/bin`, a directory that this image leaves off PATH. Add `export PATH="$HOME/.local/bin:$PATH"` right after the install line.

**Missing credential exchange.** The draft obtains an OIDC token but never trades it for temporary AWS credentials. Append these steps to `before_script`:

```yaml
    - export AWS_WEB_IDENTITY_TOKEN_FILE="/tmp/oidc_token"
    - printf "%s" "$GITLAB_OIDC_TOKEN" > "$AWS_WEB_IDENTITY_TOKEN_FILE"
    - >
      aws sts assume-role-with-web-identity
      --role-arn "$AWS_ROLE_TO_ASSUME"
      --role-session-name "gitlab-claude-$(date +%s)"
      --web-identity-token "file://$AWS_WEB_IDENTITY_TOKEN_FILE"
      --duration-seconds 3600 > /tmp/aws_creds.json
    - export AWS_ACCESS_KEY_ID="$(jq -r .Credentials.AccessKeyId /tmp/aws_creds.json)"
    - export AWS_SECRET_ACCESS_KEY="$(jq -r .Credentials.SecretAccessKey /tmp/aws_creds.json)"
    - export AWS_SESSION_TOKEN="$(jq -r .Credentials.SessionToken /tmp/aws_creds.json)"
```

The token goes to a file first, the `aws sts` call saves its response as JSON, and `jq` reads the three credential values out of it. This is why `jq` and `aws-cli` appear in the package list. The call also depends on `AWS_ROLE_TO_ASSUME`, the CI/CD variable that holds the IAM role's ARN.

**Missing job variables.** The Amazon Bedrock example ends with a `variables` block that the draft omits:

```yaml
  variables:
    AWS_REGION: "us-west-2"
    CLAUDE_CODE_USE_BEDROCK: "1"
```